**How expensive is telling Claude to "be thorough" and answer in headed sections?**

Anthropic measured one such case in August 2026, on a 20-issue triage job run on Claude Sonnet 5 with prompt caching on. One instruction asked for a memo with six headed sections (problem summary, evidence, duplicate check, recommended label, next steps and confidence) and added "Be thorough and explicit."

The memo consumed six times the output tokens of a two-line LABEL/SUMMARY answer. It cost 2.8 times as much as a one-line `DECISION | LABEL | REASON` answer. These are means of three runs at list prices. The memo ran with `max_tokens` at 3,000 and the shorter formats at 700, and no response reached its cap. The test varied the headings and the "thorough" wording together.